Three outcomes are possible for a privilege log entry in a first-pass review: keep the privilege designation with no flag (✅), keep it but flag it for an attorney (✅ + ⚠️), or recommend that it be removed while writing down the reasoning (❌). These correspond to confidently privileged, uncertain, and confidently not privileged. This three-state sorting is how the privilege-log-review skill works in Anthropic's claude-for-legal repository, where it belongs to the litigation-legal plugin.